The survey build prompt in Anthropic's Claude Code Migration Kit (`prompts/05-survey-build.md`) says that a recurring error pattern is "a rulebook indictment, not N hand-fixes." When the same kind of build error keeps appearing, the prompt puts the blame on the migration's rulebook. It tells Claude to do two things in response: queue the rulebook amendment for the human, and propose regenerating the slice that the rule touched.